**Does Anthropic store my CMEK key on its side once I add it, like an uploaded secret?**

No. With customer-managed encryption keys (CMEK), the key stays in your own key management service (KMS). What Claude holds is a record that points to that key.

That leaves you with two separate things to manage, and deleting one is a different action from deleting the other. Deleting the key happens in your KMS, and afterward Anthropic can't recover the data that the key protects. Deleting the record happens in Claude, through **Delete encryption key** in the Claude Console, and is allowed only while no workspace uses the key. When a runbook or a ticket says "delete the key", make it say which of the two is meant.